Five skills cover the tasks of an Etsy print on demand seller in one Claude plugin: checking a design (`check-design-rights`), reviewing existing products (`check-pod-products`), researching keywords (`find-pod-keywords`), writing for a group of products (`write-many-pod-listings`) and writing for a single one (`write-pod-listing`). They come together with a Makebox connector to `mcp.makebox.ai` in the plugin named Print on Demand Listings for Etsy.